# Runbook: deploying Claude for Word with the custom manifest

**Audience:** IT administrators deploying the Claude for Word add-in to multiple users.

**When to use it:** The organization has disabled the Microsoft 365 setting "Let users access the Office Store". Under that condition, an add-in deployed by an admin may never show up for users, and deploying from the custom manifest, an XML file for the add-in, works around the problem.

## Procedure

1. Download the manifest and store it in a secure location:

   ```
   https://pivot.claude.ai/manifest-word.xml
   ```

2. Sign in to the Microsoft 365 Admin Center at https://admin.microsoft.com and open Settings, Integrated apps.
3. Select "Upload custom apps".
4. Choose "Office Add-in", then "I have a manifest file on this device", and upload the manifest.
5. Decide who receives the add-in. The four choices are the entire organization, specific users, specific groups, and just yourself for admin testing.
6. Review the settings and select "Deploy".

## After deployment

The add-in can take up to 72 hours to appear for the people you assigned, so its absence on the first day does not by itself mean that the deployment failed. Some users may have to restart the Office app before they see it.

A short notice to users can cover what they need:

> Claude for Word has been deployed to your account and may take up to 72 hours to appear. Look for Claude in Word's Home ribbon, and restart Word if you don't see it. The first time you use it, sign in with your Claude credentials.